Name lookups from Dmitri's agent sandboxes get no answer on his Standard GKE cluster, which uses kube-dns with a DNS cache on its nodes.

The cause is NodeLocal DNSCache. Self-hosted Claude Managed Agents sandboxes run as gVisor pods, and on a kube-dns cluster with the cache their DNS queries to the kube-dns ClusterIP are dropped, because GKE Sandbox does not support the cache's node-level interception. In the `cma-sandboxes` Helm chart, `gke.dns: nodeLocalCache` points the sandboxes at the cluster's `kube-dns-upstream` Service instead. Dmitri finds that Service's address:

```sh
kubectl -n kube-system get svc kube-dns-upstream -o jsonpath='{.spec.clusterIP}'
```

He puts the printed address in his settings file, since Helm refuses `nodeLocalCache` without it:

```yaml
gke:
  dns: nodeLocalCache
  kubeDnsUpstreamIP: <printed address>
```

The sandboxes then get that nameserver and the cluster's usual search list.